Monthly API credits are a benefit included with the Claude Max, Ultra, and Team plans, and discounted Team plans receive them too. The credits are for the Claude Platform, and their purpose is to let subscribers build Claude into their own apps and agents with the Claude API. Three plans are not eligible for this monthly credit: Free, Pro, and Enterprise.